Sam works from a coworking space and speaks prompts to Claude Code on a laptop. On Monday, a recording ends with `No audio detected from microphone`. On Tuesday, the message is `No speech detected`. They sound alike but call for different fixes in Claude Code voice dictation.

Monday's message means recording began but captured silence. Sam should confirm that the right input device is the system default and that its level isn't muted or near zero. On Windows that is Settings → System → Sound → Input, and on macOS it is System Settings → Sound → Input.

Tuesday's message means audio did reach the transcription service, which recognized no words in it. Sam can move closer to the microphone, cut background noise, and check that the dictation language, changeable in `/config`, matches the language being spoken.